The inventory-planner skill in Anthropic's small-business plugin presents its reorder recommendations as a buy list with a fixed order. The list opens with two figures: the total dollar amount and the count of items about to stock out. Four groups come after those figures, in this sequence: order now, order soon, slow movers, and anything with too little history to judge.